For a developer newsletter, an editor is assembling a sidebar of references and needs Anthropic's full write-up of Claude Mythos Preview. Her draft points to the document shared by Claude Fable 5 and Claude Mythos 5, because it has "Mythos" in the title.

That link belongs to different models. Claude Mythos Preview has a system card of its own, a system card being Anthropic's detailed documentation of a Claude model. The Claude Mythos Preview System Card is at https://www.anthropic.com/claude-mythos-preview-system-card, and it is not paired with a Fable model. On the Model cards page of the Claude Platform documentation (https://platform.claude.com/docs/en/resources/overview), it is an entry separate from the Claude Fable 5 and Mythos 5 System Card. The editor swaps in the address containing `mythos-preview`.